Commuters ask a transit app, "When does the next 14 bus reach Elm Street?" The answer sits in the agency's live arrivals service. The developer's workaround tells Claude to write a line such as `LOOKUP 14 Elm` and then searches the reply text for that pattern.

Tool use with Claude replaces this convention. It integrates external tools and functions directly into the model's responses. When a call is appropriate, the model can output instructions for calling a tool, together with parameters, instead of plain text.

The developer defines a JSON schema for each tool. For the transit app, that could be an arrivals lookup with a route and a stop as parameters. The model uses the schemas to determine when to use a tool and how. The app then runs the function and passes the result back. In the Anthropic Java SDK, a tool and its parameters can also be derived from a Java class.